**Q: Helena by Enrich Labs and SEO: keyword research only?**

No, it goes past research. Helena by Enrich Labs is a Claude marketplace plugin that links Claude to an autonomous AI marketing agent, and search engine optimization (SEO) is one of its listed areas. According to the listing, Helena researches keywords, and it also drafts or publishes two kinds of content: blog posts and landing pages. Both drafting and publishing are named, so the agent's SEO work can stop at a draft or carry a blog post or landing page through to publication.